**Where would logging and argument validation for my custom tools live without SDK hooks? Python, Claude Managed Agents.**

Put them in your event loop. With Claude Managed Agents (beta), a call to a custom tool arrives as an `agent.custom_tool_use` event, and your client sees each one before it responds with `user.custom_tool_result`. Logic from a Claude Agent SDK `PreToolUse` hook runs before your function, and `PostToolUse` logic runs after it. Here `check_args`, `get_weather` and `log_result` are your own functions:

```python
for event in stream:
    if event.type == "agent.custom_tool_use":
        check_args(event.input)              # former PreToolUse logic
        result = get_weather(**event.input)
        log_result(result)                   # former PostToolUse logic
        client.beta.sessions.events.send(
            session.id,
            events=[{
                "type": "user.custom_tool_result",
                "custom_tool_use_id": event.id,
                "content": [{"type": "text", "text": result}],
            }],
        )
```

Built-in tools run in the session sandbox and are reviewed through `permission_policy` instead.